**Launch choices that vanished over lunch**

Sipho, a payments developer, opens his Claude Code session list each morning with a chosen model and permission mode. One day he returned from a long break, dispatched three tasks, and found they had started without those choices.

The list is agent view (research preview), opened with `claude agents`, and flags that shape new sessions are its dispatch defaults. After an auto-update, an agent view left alone for about an hour can relaunch itself onto the new build. Before Claude Code v2.1.274, the relaunched view kept only `--cwd` and configuration flags such as `--settings` and `--mcp-config`, so later sessions lost the defaults.

Version 2.1.274 made the relaunched view keep `--model`, `--effort`, `--permission-mode`, `--allow-dangerously-skip-permissions`, and `--agent`. On that version or later, Sipho passes his flags once when opening agent view, and they survive the relaunch.